After a merger, Wei administers Claude Code for staff who belong to two separate Anthropic organizations. He wants logins from both accepted, with neither one chosen in advance.

The Claude Code setting `forceLoginOrgUUID` handles this through the shape of its value. A string holds one UUID for one organization, and an array of strings lists several. Left unset, which is the default, it lets any organization log in. A single UUID, from any settings file, also pre-selects that organization during a claude.ai or Claude Console login. Wei therefore uses an array in `managed-settings.json`:

```json
{
  "forceLoginOrgUUID": ["xxxxxxxx-xxxx-xxxx-xxxx-xxxxxxxxxxxx", "yyyyyyyy-yyyy-yyyy-yyyy-yyyyyyyyyyyy"]
}
```

This accepts logins from either organization without pre-selecting one. The managed location is essential, since Claude Code checks a login's organization only when a managed source sets the key.